**Git LFS files** (files stored with Git Large File Storage) are left as pointers when Claude Code clones a plugin or a marketplace, starting with version 2.1.274. The clone no longer downloads them. To fetch the actual files, run this command inside the checkout:

```bash
git lfs pull
```